**List versions and pagination**

List versions is the Claude Managed Agents (beta) operation that fetches an agent's full version history, so you can track how the agent has changed. Its results are paginated, and the SDK can fetch every page for you. In the Python SDK, where `client` is the SDK client and `agent` an existing agent, a plain loop prints each version's number and its `updated_at` time:

```python
for version in client.beta.agents.versions.list(agent.id):
    print(f"Version {version.version}: {version.updated_at.isoformat()}")
```